To get thorough answers from her literature review assistant, a developer secretly appends "please use parallel agents" to every message a researcher types, and even "thanks" carries the suffix.

Anthropic's orchestration mode example for the Claude API replaces that trick with standing consent, written once in the description of its `Workflow` tool, which runs subtasks as parallel agents. In Python:

```python
"Standing consent: while a system message confirms orchestration mode is on, that "
"opt-in is standing. Author and run a workflow for every substantive task by default, "
"and lean toward verifying findings adversarially. Work solo only on conversational "
"turns or trivial mechanical edits. When a system message says the mode is off, "
"revert to the opt-in rule above."
```

A mid-conversation system message turns the mode on, on models and platforms that support such messages. The text then asks for workflows on real research questions and solo work on small talk or trivial edits. After an exit notice, opt-in returns, and the user has to ask for a workflow explicitly. Fan-out multiplies token usage, so the mode suits work worth the cost.